A technical writer wants her project's assistant instructions to show teammates what a file reference looks like. Each time she types the example with its `@` sign in plain text, the whole README gets loaded into the session.

That happens because Claude Code's CLAUDE.md, the persistent instruction file, treats `@path` as an import and loads the named file into context. Import parsing skips Markdown code spans and fenced code blocks, so backticks keep a path as literal text. Compare these two lines in a CLAUDE.md:

```text
Example syntax: `@README.md`
Project overview: @README.md
```

The first line only mentions the path, while the second imports the file. For a longer multi-line example, she can put it in a fenced code block, which the import parser also skips.